**The `betas` option in the Python Claude Agent SDK**

`betas` is an option on `ClaudeAgentOptions` for enabling Anthropic API beta features from the Python Claude Agent SDK. Version 0.1.12 added it. At that version, the supported value was `"context-1m-2025-08-07"`, a beta feature that provided an extended context window.